`/analyze-bond-rv`, the bond relative value command of the partner-built LSEG Financial Analytics Plugin, relies on four groups of LSEG tools: bond pricing, yield curves, credit curves and scenario analysis. The command file sets out the workflow that calls those tools. For domain knowledge it points to the plugin's `bond-relative-value` skill, which covers spread frameworks and rich/cheap assessment, the verdict that the command's report leads with.